**Q: Can my Claude Code mod see the current permission mode or which MCP servers there are? Could it change them the same way?**

It can read them, but this route does not change them. Claude Code 2.1.333 (November 30, 2026) added read-only `$.state` values for mods under `plugin: "engine"`. They cover:

- the permission mode and rules
- MCP servers
- terminal focus
- the loaded plugins

A mod could use these values to display the permission mode, check whether the terminal has focus, or see which plugins are loaded. Because the values under `plugin: "engine"` are read-only, they serve for observing Claude Code's state and not for setting it.